**Resuming a paused Claude turn on Amazon Bedrock and other clouds**

An application on Amazon Bedrock's bedrock-runtime that wants to resume paused turns with a token has to call InvokeModel, because Converse doesn't offer Resumable Messages. AWS GovCloud doesn't have the feature either, whether through Amazon Bedrock or bedrock-runtime. Beyond Bedrock, Resumable Messages is offered on Microsoft Foundry, on both the Anthropic managed and Google managed versions of Claude Models on Google Cloud, on Claude Platform on AWS, and on the Claude API itself. Its status on all of these platforms is beta.